Filtering a role list by name is the goal for a developer at a bike-share operator, who wants a script to pick out whatever Anthropic uses to reach the company's bucket. The bucket is Amazon S3 customer-owned storage for Enterprise Frontier Safeguards (EFS), a beta on Claude Platform that stores a workspace's Sealed Safety Data in the customer's cloud account.

Anthropic's access runs through seven IAM roles, each limited to one kind of work, and all of them follow one naming pattern:

```
anthropic-efs-<RoleDigest>-<ending>
```

`RoleDigest` is 20 characters long and specific to this setup. The ending is `ingest`, `read`, `maintenance`, `media-erasure`, `verify`, `transcripts` or `review`. The script can match on `anthropic-efs-` followed by the setup's digest and expect seven results, one for each ending.